**What is Picsart Media Studio? I saw it in the Claude marketplace and couldn't tell what it's for.**

Picsart Media Studio is a plugin listed in the Claude marketplace on claude.com. It lets you create, edit, and render videos and images inside Claude. The listing sums it up with the tagline "Turn your clips and photos into finished videos."

In practice, you describe what you want in ordinary language and the plugin turns that request into an editable scene, drawing on your clips and photos, files from Picsart Drive, text, and its built-in templates, looks, and transitions. It covers still images as well as video, even though the tagline mentions only finished videos.